**`reason` on a scan that is `completed` with `fail`**

The `reason` field of the `content_scan` object names the main concern when a plugin version's scan in the Plugins API is `completed` with `fail`. There are two ways forward from that result. You can change the plugin's files to address the concern and store them as a new version. Alternatively, the concern can be accepted, which is done by allowing the failed scan in claude.ai.